Stopping a query through the Amazon Redshift Data API involves both a request and a check, because the cancel request offers no guarantee that the query actually halted. According to the redshift-api skill in Anthropic's claude-tag-plugins repository, a caller sends `{"Id": "..."}` and receives `{"Status": true}`, but the attempt is only best-effort. The caller should then pass the same `Id` to `DescribeStatement` to see what happened to the statement. The action that makes this best-effort attempt is `CancelStatement`.